**Adding an organization's Plugin by uploading its files**

An administrator of a Claude Enterprise organization who has a Plugin's files ready can turn them into an organization-owned Plugin with one API call. That single call stores both the Plugin and its first version. The files travel as `multipart/form-data`, and the form may also carry a `marketplace_id` and `release_notes`, neither of which is required. The call is `POST /v1/organizations/plugins`, named Create Plugin in the Plugins API. Claude Console organizations and organizations with HIPAA readiness enabled cannot use it.